Claude Platform on AWS and Claude Models on Google Cloud (Anthropic managed) are two platforms, in addition to Claude Platform itself, where a company can offer Enterprise Frontier Safeguards (EFS) to its customers. Setup on these two does not follow the Claude Platform procedure exactly. An admin accepts the terms in the Verification Portal, and from there the company's Anthropic account team supplies the remaining steps. The team also handles several options on these platforms, such as setting up a customer's own bucket and key.